**`disableSideloadFlags` (Claude Code managed setting)**

`disableSideloadFlags` makes Claude Code reject four CLI flags at startup: `--plugin-dir`, `--plugin-url`, `--agents` and `--mcp-config`. Users could otherwise pass them to bypass the plugin marketplace allowlist for a single run. The key is a Boolean, defaults to `false`, works only in managed settings and requires Claude Code v2.1.193 or later. When it is `true`, Claude Code exits with an error naming the flags, except as `allowedMcpConfigFlagServers` allows. Cloud sessions still start.

```json
{
  "disableSideloadFlags": true
}
```